Before upgrading a ticket-tagging service from Claude Haiku 4.5, a developer at a ski-resort booking company wants a list of things to search the codebase for. Claude Haiku 5.5 (`claude-haiku-5-5`), launched October 7, 2026, can return a 400 error for several patterns that older code uses:

- manual extended thinking, set with `budget_tokens`
- the sampling parameters `temperature`, `top_p`, and `top_k`
- assistant message prefill, where the request supplies the start of Claude's reply

The service sets `temperature` and prefills an opening brace, so both need to go. A fourth risk will not show up in a simple text search. On Claude Haiku 5.5, a request that sends thinking blocks back after a change to `system`, `tools`, or earlier turns can also return a 400 error. Code that rewrites history or swaps tools mid-conversation while replaying thinking blocks needs a careful review.